# The shape of a stream that includes an advisor call

When a Messages API request includes the advisor tool (type `advisor_20260301`, in beta), two models take part. The executor model writes the response, and the advisor model is consulted server-side for strategic guidance. Only the executor streams. The advisor runs as a sub-inference, a separate model call inside your request, and its output is delivered all at once.

The events arrive in this order:

1. The executor emits a `server_tool_use` block with `name: "advisor"`. This announces that a consultation is beginning.
2. That block's `content_block_stop` event arrives, and the executor's stream pauses from this moment.
3. While the advisor works, the connection carries only the standard SSE `ping` keepalives, about one every 30 seconds. A brief consultation may finish with no ping at all.
4. A single `content_block_start` event delivers the complete `advisor_tool_result`. No deltas follow for this block.
5. The executor's output starts streaming again.

A `message_delta` event follows, and its `usage.iterations` array has been updated to include the advisor's token counts. In that array the advisor's work appears as an iteration of `type: "advisor_message"`, priced at the advisor model's rates. The top-level `usage` fields never absorb those tokens: they describe the executor alone, because the two models are billed differently.

During the quiet interval the advisor typically produces 400 to 700 tokens of text, or 1,400 to 1,800 tokens once its thinking is counted. The advisor does not write your final output. The executor generates that at its lower rate, which is where the pattern saves money.